Logs from a greenhouse-monitoring agent on the Claude API are full of lines like "Now I'll check the humidity sensor in bay four." The agent runs before dawn, growers see only the final watering plan, and the plan needs to arrive earlier.

Where nobody reads the text an agent writes between tool calls, an instruction not to write it is a candidate to test. Output tokens are produced one at a time, so commentary that is never written comes off the time to finish. The change can cost quality, though, since commentary can help keep the model on track on long tasks. The developer therefore runs the eval, the agent's scored test tasks, with and without the instruction. One check comes first: on models that write progress updates, these notes come back as thinking blocks, so the target model's migration notes should be read beforehand.